Fable, Mythos, Opus, Sonnet and Haiku are the five families that make up the current recommended Claude models on the Claude API. Fable and Mythos each come in versions 5.2, 5.1 and 5. Opus has versions 5.6, 5.5, 5, 4.8, 4.7 and 4.6. Sonnet is offered as 5.6, 5.5, 5 and 4.6, and Haiku as 5.5 and 4.5. All of these models have the status Active, with one condition: the three Mythos models are available to verified organizations only.